The GitHub plugin for Claude Code comes with suggested prompts in its Claude marketplace listing. They include "Review the latest PR on my project", where PR stands for pull request, along with "Show me failed GitHub Actions runs", "Search for repositories about machine learning" and "List open issues assigned to me". A user can try these once their GitHub account is connected.